Anthropic's AppFolio case study describes property management communication as work that takes more than quick replies. Property managers must keep detailed records of every interaction, understand complex residential histories, and make quick decisions about maintenance dispatch. Even a simple maintenance request might require checking for duplicate tickets, reviewing maintenance history, and coordinating vendor schedules. Thousands of these interactions happen monthly.